**Who can fix it? Routing Claude Science problems to the right person**

Some problems in Claude Science, which is in beta and needs a paid Claude plan, are outside what you can change in a chat. Knowing who controls the fix tells you where to send the request.

**Your IT team handles blocked previews.** A figure, table, or other preview that won't open or stays blank may mean that `*.claudeusercontent.com` is blocked by your network, VPN, or security software. Claude relies on that domain to display previews. Ask IT to allow it. Trying another network is the alternative.

**An Owner handles connector approvals for custom roles.** On an Enterprise plan, a member with a custom role may see a connector's approval prompt without the **Always allow** choice. An Owner can set the connector to **Always allow** for that role in **Organization settings > Roles** (claude.ai/admin-settings/roles), so send them the name of the connector and of your role.

**You handle the use case selection.** This applies if your organization takes part in the Life Sciences Verification Program (beta) and your admin has assigned more than one use case to you. After a message is flagged, look at which use case is selected and whether it fits your work. You can switch it, and the Help Center article at support.claude.com/en/articles/16975617 explains how.

**Claude support handles what remains.** When the troubleshooting steps don't resolve the problem, contact support. Tell them what you asked, and include what Claude showed.